A 0.x program that displayed a completion while it was being generated did so by setting `stream=True` on `client.completions.create()`. That call no longer exists in the `anthropic` Python SDK 1.x, because Text Completions (`/v1/complete`) is removed. The port has two parts: the request is opened through the streaming method of the Messages API, and the text is taken from that stream's text source.

| Role | 0.x Text Completions | 1.x Messages |
|---|---|---|
| Start streaming | `stream=True` | `client.messages.stream(...)` |
| Read the text | the streamed completion | `text_stream` |